**Can I read back the prompt and reply of a failed request from the Logs page on Claude Platform on AWS?**

No. Entries on the Claude Console **Logs** page hold neither prompts nor responses. What you get on Claude Platform on AWS is metadata for each request, including the time, the model, the workspace, token counts, and the status. That can help you place a failure in time and see which model and workspace were involved, but the message content isn't there.

Access is limited too: the Logs page requires the Admin role. If you signed in to the Claude Console as Developer, you need to sign in as Admin to view it.